Consider a Claude Enterprise member in two groups, where one group's custom role grants Claude Sonnet and the other's grants Claude Opus. That member can use both models, provided each is enabled for the organization as a whole. Grants from separate roles are combined rather than narrowed to their overlap, which is what it means for custom role model access to be additive.